**I launched Claude Code with `--permission-mode auto` on my work laptop, but it came up in Manual mode, and Shift+Tab never reaches auto. Did I break something?**

That behavior matches an admin policy. Claude Code managed settings, the settings your platform team deploys, can include this top-level key:

```json
{
  "disableAutoMode": "disable"
}
```

It takes auto mode out of the Shift+Tab cycle. Any session that would have begun in auto mode begins in Manual mode (`default`) instead, regardless of what picked auto: the `--permission-mode auto` flag, a settings file or the built-in default. You will see the effect in plan mode too, where approving a plan offers auto-accept edits in place of auto mode. Your own settings files can't override a value set in managed settings.